**Questions and answers: Anthropic's Swift package for Apple's Foundation Models framework**

*What is it, and when did it appear?*
It is a Swift package from Anthropic that lets Apple developers call Claude for more complex workflows using Foundation Models, Apple's framework for native model access from Swift. The announcement is dated June 8, 2026, and it said that Claude support would be available the following day.

*What does a developer need in order to use it?*
The developer adds the package to the project and signs in with an Anthropic API key. Typed outputs from Apple's on-device pass are then passed into a Claude request.

*Can Claude work with current information or analyze data in this setup?*
According to Anthropic, yes. Called through the framework, Claude can search the web for current information, and it can execute code for data analysis.

*Which kinds of app did Anthropic have in mind?*
Anthropic pointed to on-device features that the framework was already powering when the package was announced. Journaling apps surfaced personalized prompts, document apps summarized contracts, and learning apps explained a concept at a student's level.

*How does Claude relate to those existing features?*
Anthropic presented Claude as an addition to them, saying that adding Claude "extends each of those patterns." The on-device pass still runs, and its typed outputs become the input to Claude.